An editor at a gardening magazine, Lena, uses an agent that keeps style notes in a Claude API memory store. Last month the agent recorded a wrong rule about plant names. Her developer fixed the note, yet the wrong rule is still visible in the history, and Lena asks him to go back and rewrite the old entry.

He cannot edit it. In a Claude API memory store (beta), every change to a memory adds one memory version, an entry that records that change and who made it. His fix therefore added a new version beside the old one. Once written, a version can be changed only by redaction:

```
POST /v1/memory_stores/{memory_store_id}/memory_versions/{memory_version_id}/redact
```

Redaction does not supply new wording. Retrieving the redacted version returns `content`, `path`, `content_size_bytes` and `content_sha256` as `null`.